In Managed Agents on Claude Platform, a refusal ends the agent's turn, and the session goes idle. A refusal occurs when a safety classifier, a check on requests and responses, declines a request. To detect it, an app inspects the idle event. The turn counts as refused when either the event's `stop_reason` or its `stop_details` has the type `refusal`, so both fields need checking.